**Managed settings and Claude Code plugins**

Managed settings give an organization control over Claude Code plugins, the installable bundles of skills, agents, hooks, MCP servers, and other components. With them, the organization can allowlist marketplaces or block them, a marketplace being a catalog that plugins are installed from. It can also force-install plugins and turn off session-only loading of plugins.